**Q: What has Snowflake itself said about Claude and Claude Marketplace?**

Omar Bed-Mohamed, Director, Enterprise Technology Partnerships at Snowflake, commented in Anthropic's September 23, 2026 article. On the technical side: "Claude runs directly in Snowflake, so our customers' governance, context and permissions are already in place as the foundation for trusted insights on day one." On purchasing, Bed-Mohamed said Claude Marketplace makes it easy to extend that relationship, "letting customers direct part of their Anthropic commitment straight to Snowflake for AI workloads," and called it a motion Snowflake is growing with Anthropic across shared accounts. Using an Anthropic commitment this way was in limited preview when the article was published.